# Code review: a curl script that updates a Claude API federation issuer

This script was submitted to rename a federation issuer (an external OIDC identity provider registered with the organization), allow longer-lived tokens and turn on replay protection.

```bash
curl https://api.anthropic.com/v1/organizations/federation_issuers/$FEDERATION_ISSUER_ID \
    -H 'Content-Type: application/json' \
    -H 'anthropic-version: 2026-10-21' \
    -H "Authorization: Bearer $ADMIN_API_KEY" \
    -d '{"name": "GitHub_Actions", "max_jwt_lifetime_seconds": 259200, "check_jti": true}'
```

The URL, the `Content-Type` header and the version header are right. Three things need fixing, and one needs a caveat.

**Credential.** Update Federation Issuer does not take Admin API keys. The bearer value must be an OAuth access token scoped `org:admin`, from `ant auth login --scope org:admin` or a workload identity federation rule.

**Name.** `GitHub_Actions` has capitals and an underscore. The slug allows lowercase letters, digits and hyphens, at a length of 1 to 255. If another issuer in the organization already holds the name, the call returns 409.

**Lifetime.** 259200 seconds is 72 hours. `max_jwt_lifetime_seconds` runs from 1 to 176400, which is 49 hours. It caps the gap between an assertion's `iat` and `exp` claims. Both claims must be present, and an assertion lacking `iat` is rejected.

**Replay protection.** `check_jti` makes the jwt-bearer exchange enforce single use of a token's `jti`. It covers only assertions that have a `jti` claim. Tokens without one are still accepted, with no single-use enforcement.

Corrected version:

```bash
curl https://api.anthropic.com/v1/organizations/federation_issuers/$FEDERATION_ISSUER_ID \
    -H 'Content-Type: application/json' \
    -H 'anthropic-version: 2026-10-21' \
    -H "Authorization: Bearer $OAUTH_TOKEN" \
    -d '{"name": "github-actions", "max_jwt_lifetime_seconds": 176400, "check_jti": true}'
```